**Q: Which outside tools can Anthropic's Design plugin connect to, and what does each kind add?**

The README of the Design plugin in anthropics/knowledge-work-plugins lists five categories of MCP integrations, the connectors that link the plugin to your tools, each with examples:

- A design tool (Figma) lets you pull designs, inspect components and access design tokens.
- User feedback tools (Intercom, Productboard) provide raw feedback, feature requests and NPS data.
- A project tracker (Linear, Asana, Jira) links designs to tickets and tracks implementation.
- A knowledge base (Notion) supplies brand guidelines, design principles and a research repository.
- Product analytics (Amplitude, Mixpanel) gives usage data for research synthesis and design decisions.

The full list of supported integrations is in the plugin's CONNECTORS.md file. These connections are optional, since every command and skill works without them.